**Rolling revised instructions out to agents**

A developer at an online bike shop maintains return-handling instructions that three support agents share. After each edit she writes the release down in a spreadsheet and wonders whether every agent needs repointing.

When the instructions are an `anthropic_skill`, the Anthropic Terraform provider resource that publishes a folder of files as a skill, versioning is built in. Any apply that changes one of the skill's files publishes a new version, and the `latest_version_id` attribute identifies the newest.

The agents need no edit as long as each lists the skill in its `skills` argument with no `version`, because an agent configured that way uses the latest version. Her routine becomes editing the file, running `terraform apply`, and checking `latest_version_id` to see which version is now current.